**Close reading: the `MODE_ENTER` string, sentence by sentence (Python, Claude API)**

Four sentences switch on the orchestration mode in Anthropic's Python example, which runs `claude-opus-5-6`. The mode is a session state that makes fan-out to parallel subagents the default, and this text announces it as a mid-conversation system message, a feature that requires a supporting model and platform.

```python
MODE_ENTER = (
    "Orchestration mode is on: optimize for the most exhaustive, correct answer rather than "
    "the fastest one. Use the Workflow tool on every substantive task, sized to the problem's "
    "natural decomposition rather than the maximum the tool allows. See the Workflow tool's "
    "description for standing consent, granularity guidance, and quality patterns. Work solo "
    "only on conversational or trivial turns."
)
```

*Sentence one* flips the mode and sets the priority: exhaustive and correct over fast.

*Sentence two* makes Workflow, the tool that launches subagents, the default for substantive tasks. It ties the number of subtasks to how the problem naturally divides, so the tool's ceiling is not a target.

*Sentence three* is a pointer. The reminder is brief on purpose, and the heavyweight instructions live in the tool description. There the model finds standing consent, granularity guidance for sizing a fan-out, and three quality patterns: a verification wave (second agents check the first agents' findings), a completeness critic (one agent hunts for what the others missed), and multiphase sequencing (separate workflow calls, with results read between phases).

*Sentence four* states the exception: conversational or trivial turns are handled solo.

The full text is sent once, at switch-on. Two siblings cover the rest of the lifecycle. `MODE_REFRESH` is a single line re-sent only after several user turns, with `TURNS_BETWEEN_REFRESHERS = 10`. `MODE_EXIT` goes out once, when the mode is turned off.